**`ctrl+f` in Claude Code 2.1.47**

`ctrl+f` became the key for killing all background agents in Claude Code 2.1.47, replacing the earlier method of double-pressing ESC. Claude Code is Anthropic's agentic coding tool for the terminal. After this change, pressing ESC to cancel the main thread leaves background agents running, which the changelog describes as giving more control over agent lifecycle. The release also reduced teammate navigation to a single key, Shift+Down, which wraps around; previously both Shift+Up and Shift+Down were used.